A laundry pickup service's chatbot on Claude Sonnet 5.6 looks up driver slots. When sending a lookup result back, its Python code rebuilds Claude's previous message by hand, copying only the function request and dropping the reasoning entries because they appear blank.

Those entries are `thinking` blocks, and during tool use the Claude API requires them: the follow-up request must include the `thinking` blocks of the last assistant message. They look blank because `display` defaults to `"omitted"` on Claude 4.7 and later models, which leaves the `thinking` field empty. An empty block still goes back.

Resending the whole `content` array unchanged preserves any that were returned:

```python
messages = [
    {"role": "user", "content": "Can you collect my shirts on Friday?"},
    {"role": "assistant", "content": response.content},
    {"role": "user", "content": tool_results},
]
```

Here `response` is Claude's first reply and `tool_results` is the list of `tool_result` blocks. The same code works when Claude skipped thinking.